A product designer for an online tutoring site dislikes the default look of video calls and wants the screen arranged her own way. She asks her developer what their options are and which would ship soonest.

Three guides in the use-case index of the `zoom-general` skill, part of the partner-built Zoom plugin for Claude in anthropics/knowledge-work-plugins, separate the options. If the lesson is a real Zoom meeting and the site should wrap its own interface around it, "Custom Meeting UI (Web)" uses the Meeting SDK Component View. If the team wants a custom session experience, "Custom Video" helps decide between the Video SDK and related components. If speed matters most, "Prebuilt Video UI" uses the UI Toolkit for faster delivery of an interface based on the Video SDK.

The files are `use-cases/custom-meeting-ui-web.md`, `use-cases/custom-video.md`, and `use-cases/prebuilt-video-ui.md`.